Claude Science, once moved from its standalone app into Claude on web and desktop, requires no separate software to install. After a user has finished setting it up, they can check in on long-running analyses from another computer or from the Claude mobile app. Anthropic described both points on December 15, 2026, as ways the move makes the product easier to use.